Law firms using a contract-summary product keep asking to put their Claude usage on their own Claude account, and the developer wants the shape of the work before estimating it.

Linked billing, part of the Claude Platform OAuth beta on the Claude API, links a customer in three steps:

1. Your back end creates a user profile (a record in your organization that stands for the firm) once and stores its ID.
2. When someone clicks the link button, your back end sends a pushed authorization request to `auth.claude.com` and redirects the browser to the approval page. The person signs in, selects the organization and approves.
3. `auth.claude.com` redirects back with a code. Your back end checks `state` and `iss`, exchanges the code for the connection ID and OAuth tokens, and stores them.

Endpoints and behavior can change during the beta, which might not suit production use.